**Checking the model and putting sessions away in VS Code**

To see which model is current, a user of Claude Code's VS Code extension can look at the input footer, where version 2.1.257 placed a model pill that opens the picker, with its "More models" page and Effort row. Sessions can be set aside and brought back with Unarchive from the collapsible "Archived sessions" group at the bottom of the list. The action that puts them there, formerly "Delete session", is now "Archive session".